Mei is a consultant writing an administration script for a client. The script has to see which workspaces are on a federation rule, attach one and detach another. The client handed her an Admin API key, and she wonders whether that is the credential she should build around.

It is not. All three federation rule workspace endpoints in the Claude API, which add, list and remove workspaces under `/v1/organizations/federation_rules/{federation_rule_id}/workspaces`, reject Admin API keys. Each one requires an OAuth access token with the `org:admin` scope.

There are two places that token can come from. The first is this command:

```
ant auth login --scope org:admin
```

The second is a workload identity federation rule. Mei's script should use a token from one of those two routes for its POST, GET and DELETE calls.